`research-start`, the research roadmap skill in the legal-clinic plugin of Anthropic's claude-for-legal repository, lists three things it does not do. It does not provide authoritative citations, "explicitly, by design", so the student verifies every cite before using it. It does not replace legal research: it accelerates the "where do I start" phase and leaves the research to the student. It does not guarantee a complete roadmap either, since research may reveal sources the roadmap missed. The roadmap itself also says it does not replace Westlaw.